**What should my verifier expect on the day Anthropic replaces a checkpoint signing key? Is there a gap?**

A rotation of the Access Transparency transparency log's key (beta, Compliance API) is a cutover. From some checkpoint onward, the new key signs in place of the one that it replaces. In a planned rotation, the new key is listed in `log_keys` from `GET /v1/compliance/transparency_log/keys` before it signs anything, so you can pick it up early. Earlier keys remain in the list, which means that a checkpoint you saved before the rotation still verifies afterward. The advance listing is tied to planned rotations; a key added beside the current one is listed after it starts signing.